**Q: I write Go all day and just started with Claude Code. Is there some add-on that gives it real language-server support for Go?**

Yes. The Claude plugin marketplace lists one called Go LSP (gopls), described as a "Go language server for code intelligence and refactoring." It integrates gopls, which is the official Go language server, into Claude Code to support Go development. A language server is a program that analyzes code in a given language and supplies information about it to a development tool. The Go LSP (gopls) plugin connects that analysis of Go projects to Claude Code, so the server doing the work is gopls itself.